The single-agent-loop-kit's Baseline step includes a dry run for any new eval runner. Before the runner meets a model, it is run once with no model in the loop: each stand-in for a write is called directly, and Claude checks that nothing real changed. The point is that the probe, the small first run against a model, should not be the first time a stand-in gets exercised.